# Network review for self-hosted Claude Managed Agents 0.20.0: egress and name resolution

Egress is outbound network traffic, and self-hosted Claude Managed Agents can route sandbox egress through an egress gateway. This review lists what breaks on upgrade to 0.20.0, grouped by the kind of failure.

## The chart rejects your values
On Kubernetes, when upgrading from 0.17.0 or earlier, IPv6 entries in `egress.gateway.internalCIDRs` are refused. Remove them. Then verify that, without that list, the egress gateway can still get to three destinations: the Kubernetes API, DNS, and your server.

## Sandboxes never start
On Kubernetes from 0.16.0 or earlier, with `egress.mode` at `closed` or `gateway`, two open routes block sandbox startup: internet access over IPv6, and access to node-level DNS such as NodeLocal DNSCache. Run the startup checks on your own and close whichever route is open.

## Sandboxes get cut off
The Kubernetes egress gateway can run out of memory with a limit under `1Gi`. From 0.17.0 or earlier, set `egress.gateway.resources.limits.memory` to `1Gi` when you upgrade with `--reuse-values` or when your sandbox values file specifies less.

## Names stop resolving
On Docker Compose from 0.17.0 or earlier, look for hostnames without a dot, like `proxy`. One that sits in an `issuer_url`, a vault credential, or a URL used by an existing session must stay, because tokens and credentials depend on it. Make it resolve by mapping it to its address under `extra_hosts` in `docker-compose.yml`, for `cma-server` and for any `cma-egress` service. Every other dotless name for an outside host should become a fully qualified name.